Whether a Claude Code cloud session can execute inside your own network depends on where it was started. A terminal launch with `claude --cloud` or an `--environment` dispatch qualifies, as does a cloud scheduled task, the desktop app, the mobile app, or claude.ai/code. Sessions from Code Review and Claude Security do not qualify yet. The destination that accepts the qualifying sessions is a self-hosted environment, offered in public beta to Team and Enterprise organizations.